**Seeing cache read and cache write tokens in Claude Code**

Token usage in Claude Code can be viewed split into input, output, cache read and cache write, with cache tokens included in the totals. That counting and breakdown arrived on August 4, 2026, with version 2.1.221. The place that shows them is the Stats panel.